`content()` on an agent message event returns the blocks that make up what a Claude Managed Agents agent said. In the Anthropic Java SDK's beta session stream, each block has a `text()` method used with `ifPresent`, and the text block it yields has its own `text()` holding the string. The code runs only after `event.isAgentMessage()` confirms the event kind.

```java
if (event.isAgentMessage()) {
    event.asAgentMessage().content().forEach(block ->
        block.text().ifPresent(textBlock -> System.out.print(textBlock.text())));
}
```